**Why saving only the tokens after some approvals leaves your records stale**

A handler that stores fresh OAuth tokens but keeps the old connection ID will be wrong in one Linked billing case (beta, Claude Platform). There, the code exchange terminates the customer's earlier connection, ends its tokens, and issues a connection with a different ID, so both stored values must be overwritten. The trigger is an approval whose scopes differ from the connection's current ones, for instance moving a customer from `billing:attribution` to `billing:attribution offline_access`: a change of scopes.